**I have the ID of a memory. Can I put that in the redact URL of the Claude API?**

No, the redact URL has no place for a memory's ID. The Claude API's beta Redact a Memory Version endpoint works on a single version, meaning one recorded change in a memory's history, and it takes two string path parameters:

- `memory_store_id`: the ID of the memory store that holds the version, in the form `memstore_...`.
- `memory_version_id`: the ID of the memory version to redact, in the form `memver_...`.

They fit into the path like this:

```
POST /v1/memory_stores/{memory_store_id}/memory_versions/{memory_version_id}/redact
```

The prefixes offer a quick check: the first ID should begin with `memstore_` and the second with `memver_`.